`client.beta().messages().toolRunner(...)` is the Java SDK entry point for the Claude API's beta tool runner, which executes tools and repeats requests automatically. It takes `ToolRunnerCreateParams` and returns a `BetaToolRunner`. The builder's `.initialMessageParams(...)` receives a `MessageCreateParams` for the first request, and `.maxIterations(10L)` bounds the loop. In this Claude Opus 5.6 example, `getWeather` is an already defined tool.

```java
BetaToolRunner runner = client.beta().messages()
    .toolRunner(ToolRunnerCreateParams.builder()
        .initialMessageParams(MessageCreateParams.builder()
            .model(Model.CLAUDE_OPUS_5_6)
            .maxTokens(1024)
            .addUserMessage("Will it snow in Denver?")
            .addTool(getWeather)
            .build())
        .maxIterations(10L)
        .build());
```